**Q: A colleague told me the Claude Messages API is zero data retention eligible across the board, so the model we choose makes no difference. Can I rely on that?**

Your colleague has half of it right. The Messages API, meaning standard calls to `/v1/messages` that generate Claude responses, is eligible for zero data retention (ZDR). The eligibility is conditional, though: restrictions apply to Covered Models, which is Anthropic's term for the models subject to those limits.

The mix-up may come from a separate fact. The Messages API is available for all models, with none excluded, but availability and data handling are different questions. A model can be callable through the Messages API and still fall under the Covered Models restrictions for ZDR, so find out whether yours does.